**Worked example: reading a hill-climbing status table**

The `/claude-api hillclimb` loop improves a Claude app against a fixed eval, one change per round, and summarizes its history in a status table. After two rounds it might look like this:

| round | change (one line) | test | train | s/turn | out toks | tool calls | $/run | spend |
|---|---|---|---|---|---|---|---|---|
| 0 | baseline | 0.62 | 0.60 | 19.8 | 480 | 3.1 | $2.60 | 2.60 |
| 1 | when-to-search rule | 0.70 | 0.73 | 19.5 | 492 (1.0×) | 4.2 (1.4×) (up) | $2.97 (1.1×) | 9.70 |
| 2 | effort=medium | 0.68 | 0.71 | 11.2 | 310 (0.6×) (down) | 3.0 (1.0×) | $1.40 (0.5×) (down) | 12.90 |

Best so far: round 1 (test 0.70). Next: combine round-1 rule with `effort=medium` and re-check latency.

Every round gets a row, and round 0 is the baseline. Later rows add a multiplier against baseline to output tokens, tool calls and `$/run`: round 1's 4.2 tool calls are 1.4× the baseline's 3.1. The line underneath names the leader and the next experiment.

Consider what round 2 does to `_state.json`, the loop's state file. The round number becomes 2, but 0.68 on test does not beat 0.70, so `best` stays with round 1 even though round 2 costs about half the baseline per run.

Both dollar columns are built from `cost_usd`. The full report viewer derives that value when the viewer is on disk; otherwise it is calculated from each result row's `model` × `usage`.

This table sits at the top of `narrative.md` and is refreshed after each round, so a headless run still leaves its per-round record on disk.